**Can I bundle a version bump with a config edit? My plan was to swap the new chart digest into my usual `helm upgrade` command for our Claude Enterprise MCP tunnel and go.**

Don't begin with the deploy command. For a new release of the tunnel, the starting point is the procedure for upgrading to a new release. That procedure verifies and prepares the release, and it then sends you to the ordinary steps for applying a change, which is where `helm upgrade` comes in.

The order is the same whichever tool you deploy with: upgrade procedure first, deployment second. On Argo CD, for instance, you set the new chart in the Application only after the upgrade's checks pass, and with `kubectl apply` you render the chart with the version and digest that you verified.